Ben is the only backend developer at a small logistics firm. He has been asked to let Claude call an internal route-planning service, and he would rather read working code than design the credential checks from a blank file.

Anthropic publishes a sample gateway for Claude Tag's Federated agent access at `https://github.com/anthropics/claude-tag-wif-gateway-sample`. A gateway is a service you run that receives Claude's identity token, a signed JWT, in the `Authorization: Bearer` header and verifies it directly.

The sample is written in Python. It verifies the token and pins subjects (the `sub` claim naming the organization and agent) either exactly or by organization, and it includes offline tests. Exact pinning is the stronger form, and Ben should use it if his case allows. Pinning by organization is the minimum, and it accepts every agent in the organization, including agents in channels created later.